**Which Claude apps gateway setting handles which sign-in need**

To refuse id_tokens belonging to people outside your organization, list your domains in `oidc.allowed_email_domains`, for example `[example.com]`. If the identity provider leaves email or groups out of its id_token, turn on `oidc.userinfo_fallback: true`, which does no harm with other providers. The URL that serves `/.well-known/openid-configuration` goes in `oidc.issuer`. The origin used for the `redirect_uri` and the discovery document goes in `listen.public_url`, optional only with a loopback host. All four live in `gateway.yaml`, which configures Claude Code sign-in through the gateway.